Dana has inherited a billing system that nobody on her team wrote. Management wants it brought up to date, and she worries about two things: nobody fully knows what it does, and nobody could show that a replacement behaves the same.

Code Modernization (`code-modernization`) is a Claude Code plugin in Anthropic's `claude-plugins-official` marketplace that addresses this kind of job. Pointed at a legacy codebase, it produces four things:

1. An understanding of what the code is and what it does.
2. A plan that the user approves.
3. The modernized code.
4. Proof that the new code behaves like the old.

For Dana, the first item covers the missing knowledge and the fourth covers the comparison. The second keeps the decision with her side, because nothing is built until the plan is approved.